**Can my model have its refusals retried by the API?**

An app that calls `claude-sonnet-5-5`, `claude-sonnet-5-6`, `claude-opus-5`, `claude-opus-5-5`, `claude-opus-5-6`, `claude-fable-5`, `claude-fable-5-1`, `claude-fable-5-2`, `claude-mythos-5-1` or `claude-mythos-5-2` can ask the Messages API to retry a refusal on another model within the same call. The platform matters as well: the app must use either Claude Models on Google Cloud (Anthropic managed) or the Claude API, and the status is beta on both. These model and platform lists define the availability of server-side fallback.